**Claude apps gateway: the SSRF guard**

The server-side request forgery (SSRF) guard in Claude apps gateway covers the gateway's requests to your identity provider (IdP), your OTLP collectors, and `provider: anthropic` upstreams. It resolves DNS, blocks link-local and cloud-metadata addresses, plus loopback and `0.0.0.0` by default, and pins the connection to the resolved IP. Those requests then can't be redirected to cloud metadata endpoints. RFC 1918 private ranges are allowed, because IdPs and OTLP collectors commonly live on private IPs. The check works differently for other upstream providers and when a forward proxy carries the requests.